**Knowing which photos came with a request**

Carlos runs a tool for property managers who send Claude a description of damage together with photos and documents. He wants code that runs on each submitted prompt to file the photos under the right apartment. Until now he tracked uploads in a separate table and matched them by time.

The Claude Agent SDK for TypeScript passes this information to the hook that handles a submitted prompt. Version 0.3.348 added `attachments` to `UserPromptSubmitHookInput`, that hook's input type. The field holds the images and documents sent with the prompt, with a file path for each image.

Carlos upgrades to 0.3.348 or newer, reads `attachments` in his hook and copies each image from its path into the apartment's folder. The file path was announced for images, so his code does not count on one for documents.